An online pet supply store plans to run its order-support agent on Amazon Bedrock. The developer builds a forecast from Anthropic's listed figures, including $0.08 USD per session-hour of runtime, and sends it for approval.

That forecast rests on the wrong prices. When Claude Managed Agents runs on Amazon Bedrock, AWS is the party that bills the usage, and the Claude Managed Agents rates that Anthropic lists don't apply there. The developer needs to base the estimate on what AWS charges.

A similarly named option can cause confusion. On Claude Platform on AWS, Claude Managed Agents session token and runtime charges convert to Claude Consumption Units at the standard rate. The store's deployment is on Amazon Bedrock, so the rule that governs it is billing by AWS.